Code that routes requests to several Claude models can send the same interleaving beta to all of them on certain platforms, because it is accepted for any model and ignored where it does nothing. Those platforms are Claude Platform on AWS, the Claude API, Amazon Bedrock (`bedrock-mantle`), and both the Google managed and Anthropic managed forms of Claude Models on Google Cloud. The beta, which enables thinking between tool calls for extended thinking (deprecated), is `interleaved-thinking-2025-05-14`. Amazon Bedrock (`bedrock-runtime`) expects it in the request body's `anthropic_beta` array.